The binder-gauntlet step catalogue in Anthropic's `life-sciences` repository warns about generators that optimise each binder design against a structure predictor: doing so makes that predictor part of the objective. BindCraft does this with AlphaFold2-multimer, the ESM cookbook recipe with ESMFold2, and mosaic with Boltz-2. Such a predictor should not be counted as an independent check on that generator's designs, and a different predictor should be held back for step 6, the final pass.